The webhook HMAC in SEP-3415 (the Model Context Protocol Events Extension, created 2026-10-05, status Final) is the signature on each event that a server POSTs to a callback URL. It proves that the delivery is for a subscription the receiving endpoint itself originated, which is stronger than proving only that it came from the server. This stops third-party deception. It does not stop third-party flooding: an attacker can aim a subscription at a victim's URL, and the victim still receives every POST. Mandatory endpoint verification handles flooding separately.